Raw biological data sits on one side of a gap, and actionable patient stratification sits on the other. Bridging that gap, with histopathology as the first area covered, is the purpose that a listing on the Claude marketplace gives for one connector in particular. That connector is Owkin, which can be added to Claude and currently powers the HistoPLUS agent.